**Q: Which Claude Code version ships inside Claude Desktop v1.37937.1? I'm filling in a version inventory.**

Version 2.1.246. Claude Desktop includes its own copy of the Claude Code CLI (command-line interface), and v1.37937.1, released on 2026-08-25, updated that bundled CLI to 2.1.246. Take care with the date, because v1.37937.0 came out the same day and the update to 2.1.246 was listed under v1.37937.1. The bundled version changed again later: Claude Desktop v1.40609.1 (2026-08-30) moved it to 2.1.255, so record the Claude Code version against each specific desktop release.